**Q: Scrolling in Claude Code's fullscreen view feels different in Ghostty since I updated. It used to pick up speed and now it doesn't. How do I get the old feel back?**

What you lost is fullscreen scroll acceleration. Claude Code 2.1.352 changed it to be off by default in three terminals: Terminal.app, Ghostty and Rex. The feature wasn't removed, and only the default changed. To turn it back on, set `wheelScrollAccelerationEnabled` to `true`.

The same fix applies if you use Terminal.app or Rex: acceleration starts off in fullscreen as of 2.1.352, and setting `wheelScrollAccelerationEnabled` to `true` restores it.